A startup engineer has brainstormed thirty possible functions for her inbox assistant. She suspects that exposing all of them is a mistake but needs a principle for choosing.

Anthropic's September 29, 2025 article on the Claude Agent SDK calls tools the primary building blocks of execution for an agent. Tools are prominent in Claude's context window, which makes them the primary actions Claude will consider when deciding how to complete a task. Anthropic draws two pieces of advice from this. Developers should be conscious of how they design tools in order to maximize context efficiency, and tools should be the primary actions they want the agent to take. For its example email agent, Anthropic suggests tools like `fetchInbox` or `searchEmails` as the agent's primary, most frequent actions. The engineer can sort her list by asking which functions fit that description.